**Archived a session mid-run. Will the agent still write a wrap-up?**

*My cleanup script archives old Claude Managed Agents (beta) sessions, a few of which have dynamic workflow runs open. I assumed the agent would get to comment on each run as it usually does.*

It won't. Ordinarily a finished run produces an ending notice that the server sends to the agent, and the agent takes a turn on it. A run that ends because the session was archived or terminated gets neither the notice nor the turn. What your client sees instead is `session.status_terminated`, so break your event loop there.

After archiving, the run's `workflow_run.status_ended` doesn't arrive on the stream either. List the session's events to read it; a run ended by archiving has `result.type` `stopped`.